**Five inputs for a monthly car insurance premium**

Pricing a policy in Anthropic's example support chatbot on the Claude API takes two text values and three whole numbers. The vehicle's `make` and `model` have type `string`. Its `year` and `mileage`, along with the primary driver's `driver_age`, have type `integer`. None is optional, as the Python schema shows:

```python
"required": ["make", "model", "year", "mileage", "driver_age"],
```

The description states that the result is a monthly figure:

```python
"description": "Calculate the insurance quote based on user input. Returned value is per month premium.",
```

The client-side tool defined this way, and executed by the application, is named `get_quote`.